A type checker lights up on a video-captioning pipeline after its `anthropic` Python SDK moves to 1.x. The flagged lines are annotations for a custom network layer and for proxy settings, and both names were imported from the SDK itself.

SDK 1.x removed those re-exports. `anthropic.Transport` and `anthropic.ProxiesTypes` are gone, along with `AsyncTransport` and `ProxiesDict` from `anthropic._types`. The replacements come from `httpx2`, the `httpx` fork that the SDK now uses: `httpx2.BaseTransport` for synchronous transports, `httpx2.AsyncBaseTransport` for asynchronous ones, and `httpx2.Proxy` or a plain proxy URL string for proxies.

```python
# Before
def build_client(transport: anthropic.Transport): ...

# After
import httpx2

def build_client(transport: httpx2.BaseTransport): ...
```

Because the module now imports `httpx2` directly, the project should declare it as a dependency with `httpx2>=2.0`.